**Configuring computer tools one at a time**

Each tool in `computer_toolset_20260801`, the computer toolset in Claude's beta Messages API, can be given its own configuration. The key for a tool is simply its member name, the value that shows up in `name` on that tool's `tool_use` blocks, and every such field is optional. For example, these block names double as configuration keys:

```
scroll
wait
screenshot
zoom
```

The object that gathers these per-tool fields is `BetaComputerToolsetConfigs`.